Each change to a ChatGPT advertising setup is held until the user approves it. That is the promise in the Claude marketplace listing for a plugin whose MCP can build campaigns, ad groups and ads, pull performance reports, and manage budgets, bids, audiences, pixels and product feeds. The MCP is Markifact's OpenAI Ads (ChatGPT ads) MCP, and the plugin that uses it is called OpenAI Ads by Markifact.